Among the three headers on every Claude Managed Agents webhook delivery (`webhook-id`, `webhook-timestamp` and `webhook-signature`), `webhook-id` is the one that identifies the event. Its value duplicates the top-level `id` in the JSON body, so a payload containing `"id": "whe_9d5c1f7e..."` arrives with `whe_9d5c1f7e...` in that header too. Despite traveling in the HTTP request, the header does not count or label individual attempts. When Anthropic retries an event, the header and the body field both keep the value they had the first time.